An engineering manager at a bike-sharing startup has turned on metrics logging in Claude Code to see how much the team uses it. A developer is drafting an onboarding note that reads, "Nothing from our Claude Code usage is kept," because the organization has zero data retention (ZDR).

That sentence claims too much. ZDR prevents customer prompts and responses from being stored at rest after the API response is returned, except where needed to comply with law or combat misuse. When metrics logging is enabled in Claude Code, productivity data, such as usage statistics, is exempted from ZDR and may be retained.

A correct note separates the two kinds of data. Prompts and responses fall under the organization's ZDR coverage, while the productivity data may be kept because the team has metrics logging enabled.